**Sliding window over chat history, Claude Haiku 5.5. Recent turns are byte-identical to what the API returned. Why would their thinking be invalid?**

A thinking block depends on the messages it followed, so leaving the block itself untouched isn't enough. Claude Haiku 5.5 is a model with preserved thinking, and on those models a change to the system prompt, the tools or an earlier message can invalidate the thinking after it. The request then fails what the Claude API calls the prefix check, and it can get a 400 error. A sliding window deletes earlier messages, and a client-written summary replaces them. In both cases the surviving turns hold thinking whose preceding messages no longer exist. Strip the thinking from those turns, or send `"drop_block"`, which needs a beta header.